**Q: We're about to let an LLM judge's scores decide which prompt edits we keep in our Claude API app. What has to happen first?**

Check the judge against people. An LLM judge is a model that grades other outputs, and its scores shouldn't steer changes until you know how often it matches human judgment. Have a person label a few dozen cases independently, run the judge on those same cases, and report the agreement rate.

Look hardest at the clear-cut cases, where the right verdict is obvious. If agreement there lands well below about 90%, the judge prompt needs another iteration before you act on its scores. Revise it, measure agreement again, and only then use the scores to choose between prompt edits.